`chat_message:write` and `chat_channel:read` are two scopes for the Zoom Team Chat API. A scope is a named permission that a Zoom app is granted. Both are listed as common scopes in `references/scopes.md`, the scopes reference of the team-chat skill in the partner-built Zoom plugin for Claude, which is kept in the anthropics/knowledge-work-plugins GitHub repository. The reference introduces them with the words "Common scopes include", so the pair is a list of common examples, not a complete catalogue.

```text
chat_message:write
chat_channel:read
```